The Meko plugin, listed in the Claude marketplace as a platform for keeping shared context among AI agents and humans, has six conversation tools. Conversations are one of the things Meko saves, and it extracts facts from them into searchable memory. Each tool name in this group carries the `conversation_` prefix:

```
conversation_create
conversation_add_message
conversation_get
conversation_list
conversation_update
conversation_delete
```